**Q: Our identity provider speaks OpenID Connect. Where is the OIDC-specific version of MCP's refresh token rules?**

SEP-2207 deliberately did not create one. The Model Context Protocol (MCP) proposal "OIDC-Flavored Refresh Token Guidance," created 2026-02-04 and now Final, considered a separate specification for OpenID Connect (OIDC) and rejected it. The authors preferred a unified approach that works for both pure OAuth deployments and OIDC deployments, so the same guidance applies to your provider. Although the `offline_access` scope originated in OIDC, any OAuth 2.1 Authorization Server can adopt it as a way for clients to explicitly request refresh tokens. Because the SEP is preserved as a record of the accepted design, protocol changes made after finalization are found in the current MCP specification and its changelog.